# Installing the Agent Sandbox controller without GitHub or `registry.k8s.io`

Self-hosted Claude Managed Agents sandboxes on Kubernetes need the Agent Sandbox controller. These questions concern clusters that cannot reach the controller's usual download locations.

**Who runs the install, and when?** On any cluster except GKE, which has an add-on, a cluster administrator runs `install-agent-sandbox.sh` one time, before installing the `cma-sandboxes` Helm chart. The script comes from a checkout of anthropics/anthropic-cli at the tag of the sandboxes release you are installing, `sandboxes-v<version>`. With normal access, the command is `sh sandboxes/kubernetes/install-agent-sandbox.sh --context CONTEXT`.

**What changes when those hosts are unreachable?** Download the manifest somewhere else, copy the controller image into your registry, and give the script both copies. Here `IMAGE` is the image as `--help` prints it and `COPY` is its name in your registry:

```sh
docker buildx imagetools create --tag COPY IMAGE
sh sandboxes/kubernetes/install-agent-sandbox.sh --context CONTEXT --manifest sandbox-with-extensions.yaml --image COPY
```

**Does the copy's digest matter?** Yes. The script pins the controller's image by digest, and a copy with a different digest leaves the controller in `ImagePullBackOff`.

**Is `--image` needed on later runs?** It is. Repeat the same `--image` each time, or the controller returns to `registry.k8s.io`.

**How does a copy appear in the dry run before `--replace`?** In `dry-run.yaml`, your saved copy of the manifest, write the controller's image as your `--image` copy followed by `@` and the digest from the image that `--help` prints.